**Stopping a self-hosted runner start script from failing on writes**

To end `Resource temporarily unavailable` errors in a start script for a Claude Code self-hosted environment (public beta on Team and Enterprise plans), the runner's or orchestrator's stdout and stderr must go to a file that the script's user can create. `--log-file` doesn't do that by itself: it writes a mirror while the runner's stdout and stderr output continues. If you already pass that flag, leave it, as its file's contents are unaffected. The fix is a shell redirect placed before any backgrounding `&`, with your own writable directory in place of `<writable-dir>`:

```bash
claude self-hosted-runner --environment-secret-file /etc/claude/environment-secret --base-dir '<writable-dir>' >> "$HOME/claude-runner.log" 2>&1
```